Should `api.anthropic.com` be among the hosts a self-hosted Claude Managed Agents sandbox may contact? No: the server makes the model calls, so these sandboxes have no use for it, and allowing it gives code carrying its own Developer API key a way to move data out. Other entries carry a related risk, since a Git host or any permitted host that takes uploads can receive data. Keep the list to what commands require when `cma-values.yaml` on Kubernetes sets `egress.mode` to `gateway`.